**400 on `fallbacks` before any model ran. Common problem?**

Common enough that errors on the `fallbacks` field are one of the troubleshooting categories for Claude API server-side fallback (beta). The other two are requests that didn't fall back and responses from an unexpected model.

The API validates the request against every model you name before the first one runs, which explains the timing. These all return a 400 error:

- A list outside the limit of 1–3 entries.
- An entry key other than `model`, `max_tokens`, `thinking`, `output_config` or `speed`.
- `"default"` sent with `server-side-fallback-2026-06-01`. The `server-side-fallback-2026-07-01` beta accepts it.
- Any `server-side-fallback` beta other than those two.
- An invalid value on a supported field, such as an entry's `speed: "fast"` on a model with no fast mode.